**Decision guide: picking a TRES Finance costing method**

The tres-cost-basis skill, in the TRES Finance plugin for Claude Code, describes each cost basis strategy by how it treats lots, the batches in which an asset was acquired. The descriptions can be matched to what the user wants.

- **To sell the oldest lots first,** choose FIFO, short for first-in, first-out.
- **To follow FIFO with impairment accounting support,** choose FIFO_IMPAIRMENT.
- **To sell the newest lots first,** choose LIFO, short for last-in, first-out.
- **To cost by a weighted average across all lots,** choose AVG.
- **To maximize realized gains,** choose MAX_GAINS, which sells the lowest-cost lots ahead of the others.
- **To maximize realized losses, as in tax-loss harvesting,** choose MAX_LOSSES, which sells the highest-cost lots ahead of the others.

The choice has consequences beyond one report. A strategy change affects all future cost basis calculations and requires a recalculation, so the skill tells Claude to confirm with the user every time before executing the update. After a successful change, Claude asks whether to trigger the recalculation.

Calculated results can be read in the nested `costBasis` object on each row of the `assetBalance` query. There, `totalRealizedGains` reports net realized gains or losses, and `totalShortTermRealizedGains` and `totalLongTermRealizedGains` divide them by holding period. For disposals, `proceeds` gives the total proceeds and `cogs` gives the cost of goods sold. The total cost of current inventory appears as `costBasis` / `totalCost`.